Switching to a different model is the fix when the organization behind Claude Models on Google Cloud (Anthropic managed), the Anthropic-operated Claude API on a Google Cloud project, lacks access to the one requested. If a request naming `claude-opus-5-6` fails for this reason, for instance, it should name a model the organization does have. The sign of this situation is a 404 response for the model, carrying `not_found_error`.